Step 6 of the `tres-request-skill-update` skill, in the TRES Finance plugin for Claude Code, covers how Claude reports the result of a submission. On success Claude says: "Your feedback has been submitted — thank you! The team will review it." For a bug or blocker it adds: "If this is urgent, reach out to the team directly as well." If the TRES MCP tool `save_ai_conversation_feedback` fails, Claude surfaces the error and suggests checking that the TRES API token is valid and trying again, since the issue may be transient.